Kwame maintains the onboarding notes for a JavaScript team whose members install Claude Code through npm. He keeps a list of the errors that teammates send him, each with its fix.

- `Error: claude native binary not installed`: complete the npm install.
- `npm skipped the install script`: this is an npm 12 install issue, so it is the npm 12 install that needs fixing.
- `npm error code ENOTEMPTY` during an update or reinstall: remove the leftover package directory.
- `Native package "<name>" not found in full` during an npm install or update: free up space if the disk is full, then run the install again.

When an intern reports `ENOTEMPTY` while reinstalling Claude Code, Kwame has her remove the leftover package directory. A day later a colleague with a full laptop disk hits the `Native package` message, clears some space and reruns the install.